The fewest changes fall on a Claude Enterprise organization that already has the Claude Code and Cowork (local mode) HIPAA configuration. It keeps its coverage and every feature usable today, and at most four kinds of active settings switch off, which an Owner can re-enable in Organization settings. A chat-only organization loses many settings and some features. One without HIPAA enabled faces those changes and HIPAA's own limits. One with zero data retention (ZDR) for Claude Code replaces ZDR with its account team's help before the chat-only changes follow. All four paths lead to the unified HIPAA configuration.